A bookkeeper has a freshly generated ledger full of formulas and needs real numbers to appear in it, but she is wary of another program rewriting her file. The xlsx skill from Anthropic's anthropics/skills repository handles this with its recalculation script:

```bash
python scripts/recalc.py output.xlsx [timeout_seconds]   # default 30
```

The first argument is the workbook. The second is an optional timeout in seconds, which defaults to 30. The script path is relative to the skill's directory. LibreOffice computes the formulas on a copy of the workbook, and only their values go into the actual file. The skill requires this step whenever a file contains formulas, because `openpyxl`, the library it uses to write them, saves formulas as strings with no stored results.